Single-site entries such as `"WebFetch(domain:example.com)"` belong in `disabledBuiltinTools`, but the tool picker in Claude Desktop on third-party (3P) can't create them. The picker takes no site, and selecting `WebFetch` there removes Web Fetch for every site. In the in-app configuration window or the Enterprise Admin Console, add them by importing the full configuration as JSON with the entries included. A console import replaces the existing configuration, so build the JSON from the current configuration.